**`axScreenReader`**

`axScreenReader` is a key in the Claude Code settings file, located at `~/.claude/settings.json`. Adding it with the value `true` turns on screen reader mode permanently, so the CLI uses plain, sequential text with added labels and no visual embellishments. The mode requires Claude Code version 2.1.181 or later.

```json
{
  "axScreenReader": true
}
```